Renaming an MCP tunnel in Terraform produces a different tunnel. The old one is destroyed, and its replacement comes with a fresh `id`, `domain` and token, and without any certificates. Because `deletion_protection` is on by default, Terraform blocks this replacement unless protection has been turned off. The name involved, an optional human-readable string between 1 and 255 characters long, is the `display_name` argument of `anthropic_beta_tunnel` in the Anthropic Terraform provider.